**Following changes to the pip mirror in Claude Science**

For Python packages, an organization's Claude Science settings can hold the HTTPS URL of a pip package index mirror. When that URL is added, replaced or cleared, the Compliance API reports the old string in `previous_value` and the new one in `current_value`, using null where no mirror exists. To find such a change, check the `updates` array of `ClaudeOrganizationSettingsUpdated` activities for the type `claude_science_package_mirror_pip_index_changed`.